Waiting for the whole response before the first browser call is optional when the tool runner drives Claude's browser toolset (beta). Put the driver object itself, `browser` below, in `tools`, enable streaming, and add one more flag so that a call can start while the response is still arriving. The feature is called early start. Its flag is `runToolsEagerly` in the TypeScript SDK and `run_tools_eagerly` in Python's `client.beta.messages.tool_runner`.

```typescript
const runner = client.beta.messages.toolRunner({
  model: "claude-opus-5-6",
  max_tokens: 1024,
  tools: [browser],
  messages: [{ role: "user", content: "Open example.com" }],
  stream: true,
  runToolsEagerly: true
});
```